Production is not a supported place for one part of Anthropic's openshell-policy quickstart, the reference implementation that holds NVIDIA OpenShell sandboxes to a signed ceiling on network access. That part runs as root, and the setting `protect_signers: true` refuses that. Its intended home is a laptop where the OpenShell gateway runs in Docker. The part in question is the ops container, reached through `scripts/ops <command>`.